**Is there a pattern for a host allowlist, subdomains included, with the Anthropic Python SDK's browser toolset?**

Write a factory that takes the allowed hosts and returns a `BetaURLPolicy`, the function that checks each `navigate` address for `browser_toolset_20260801`. The inner function raises `ToolError` unless the scheme is `http` or `https` and the host equals an allowed host or ends with `"." + h`.

```py
import re
from urllib.parse import urlsplit
from anthropic.tools import ToolError
from anthropic.tools.browser import BetaURLContext, BetaURLPolicy

def example_policy(allowed_hosts: list[str]) -> BetaURLPolicy:
    hosts = [host for host in (entry.strip().lower().rstrip(".") for entry in allowed_hosts) if host]

    def policy(_context: BetaURLContext, url: str) -> None:
        if re.search(r"[\s\x00-\x1f\x7f]", url):
            raise ToolError("blocked: the address contains whitespace or a control character")
        with_scheme = url if re.match(r"[a-z][a-z0-9+.-]*:", url, re.I) else f"https://{url}"
        parts = urlsplit(with_scheme.replace("\\", "/"))
        host = (parts.hostname or "").lower()
        if parts.scheme not in ("http", "https") or not any(host == h or host.endswith("." + h) for h in hosts):
            raise ToolError(f"blocked: {url} is not on an allowed host")

    return policy
```

Pass it to your driver as `url_policy=example_policy(["example.com", "iana.org"])`. Treat this as an example, not a production policy: production code has to parse addresses the way a browser reads them.